An application that holds Arabic text both in Arabic characters and as a Latin-letter respelling has to pick which version to send to Claude. For optimal results it should send the Arabic characters. The respelled form is a transliteration, and Anthropic advises against submitting text that way when working with multilingual content. The recommendation for Claude is to use each language's native script.